A reader of a contract review from Anthropic's Legal Productivity Plugin is meant to meet the basic facts of the deal first, then the top issues, then the analysis of each major clause, then a negotiation approach, and finally a list of actions. That sequence corresponds to five headings: Contract Review Summary, Key Findings, Clause-by-Clause Analysis, Negotiation Strategy and Next Steps. The order is set by the output format of the plugin's `/review-contract` skill.